# How to show Claude the outcome of a batch without an extra round trip

One turn from Claude's browser use tool (`browser_toolset_20260801`) can contain several member calls, known as a batch action. Your executor, the application code that runs them, works through the calls in order. Suppose the batch ends with this one:

```json
{
  "type": "tool_use",
  "id": "toolu_01FkP8rTz6uYh2mNq4LsXw7v",
  "name": "key",
  "toolset_name": "browser",
  "input": { "text": "Enter" }
}
```

1. **Read the input.** The toolset has 31 members, and each sends exactly its documented parameters. For members with an optional `tab_id`, a call that omits it acts on the active tab.
2. **Check for approval before this call.** Pressing Enter in a search box is routine. Pressing it to send a message, buy something, modify an account, or accept terms needs a human's confirmation. Run the check per call, since a batch can carry several calls.
3. **Write the required block.** `key` answers with `text`, like every member other than `screenshot`, `zoom`, and the tab-management four. The text is the member's output or a short acknowledgment in the style of `Clicked element ref_2.` An `image` block is mandatory for `screenshot` and `zoom` alone.
4. **Add a screenshot.** Capture the page after the action and put it in the same result as an `image` block. Claude then has the outcome without issuing a `screenshot` call.
5. **Skip tab-management results.** `new_tab`, `list_tabs`, `switch_tab`, and `close_tab` results can't take an image. If one of them ends the batch, attach the screenshot to the last result from another member.